A localization startup has Claude translate product manuals and pass the result to a `store_translation` tool, with the text streaming onto the translator's screen. For the longest manuals, the text halts in the middle of a sentence and the tool's arguments do not parse.

The tool uses fine-grained tool streaming, the Claude API feature enabled by `eager_input_streaming: true` that sends tool input without server-side buffering or JSON validation. A response that ends with the stop reason `max_tokens` can cut a parameter off midway, which leaves the client holding incomplete input.

The stop reason is the value that says why a response ended, and the developer should check it before using the input. If it is `max_tokens`, there is a choice between retrying the request with a higher `max_tokens` value and repairing the partial input. In either case, the code accumulates the fragments and guards the JSON parse.